Accountability for a Model Context Protocol (MCP) release's calendar, review schedule, scope tracking, freezes, SDK readiness, publication and communication rests with one person, the primary release manager. A second person joins in those tasks, shares upkeep of the queue and handoff notes, and learns the procedures; that is the secondary release manager. Their job is to coordinate decisions and escalate them, while acceptance of SEPs (MCP proposals) and exception authority belong to the roles named for them in SEP-3398, the release cycle proposal accepted 2026-10-14.